Coefficient SuperAgent, a data agent listed in the Claude marketplace, shows its working for every answer it gives about company data. It reports which source data it queried, along with the filters and calculations it applied. Users who want to check the numbers themselves can open the rows behind an answer in a data table that is sortable and searchable. The listing presents these features under the heading "Analysis you can trust."